**The idle-break gate with async tools**

The idle-break gate is the rule that a Claude Managed Agents client uses to decide whether an idle session means it should stop reading the event stream. At an idle with `requires_action`, the client keeps reading. At any other idle, it stops. Creating the session with async tools, which let the agent work while its tool calls run, leaves this rule in force.